Because a tool runner issues request after request, a compaction setting applied to the whole runner would summarize the conversation on every one of them. For that reason the Anthropic Python SDK doesn't let you set the `compaction` param on a runner from `client.beta.messages.tool_runner()`. Compaction is requested on demand through `runner.compact_before_next_turn()`, with `betas=["compact-2026-09-04"]` passed at creation since this is a beta. Expect an exception from that call whenever the runner's `context_management` includes a `compact_*` edit.